**Which server setting rotates the log files in self-hosted Claude Managed Agents? I want to trim old ones before the disk fills up.**

There are no files to rotate. The self-hosted Claude Managed Agents server keeps no log files: it writes its log to standard error, and whatever collects that stream holds on to it. The same goes for telemetry, since the server stores no traces and no metrics.

Retention is therefore decided in your own systems. Your log pipeline, your OpenTelemetry collector, and your tracing backend determine how long the log, traces, and metrics are kept. To shorten or lengthen any of those periods, change it there.